**Friction, checkout and the wait on screen**

Checkout rates and revenue are affected by any friction in a transaction, and for that reason the wait a shopper feels matters especially in consumer-facing agents. That wait runs until something happens on the screen, which is not the same as the time needed to complete the task. Anthropic's "A guide to the anatomy of effective commerce agents," by Ali Shazal and Matthew Koen, names it perceived latency.